/campaign-brief is an example of a skill of your own in Claude Cowork, meaning saved work that runs with your standards from then on. Tell Claude your rules, such as brand voice and metrics framework, then prompt: "Make what we've done in this task so far into a skill called /campaign-brief." Review the skill afterward, and save it if Claude hasn't already. It carries your template, brand voice, and metrics framework, and you can share it so every campaign owner starts from the same structure.